**Q: I put `web_fetch` in `disabledBuiltinTools` and Claude Desktop is warning me. What's wrong? And once it's fixed, do users need to start new conversations?**

The spelling is wrong: the correct name is `WebFetch`. For third-party (3P) deployments, Claude Desktop v2.37337.1 (2026-10-13) added a configuration warning for a `disabledBuiltinTools` entry spelled with underscores or hyphens, and the warning gives the correct name.

New conversations aren't needed if you deliver the entry through device management. The same release changed `disabledBuiltinTools` so that a `WebFetch` entry or a bare `Bash` entry added by device management also applies to Cowork and Chat conversations that are already open.